**Who does what when a Claude provider's customer holds the EFS bucket**

A company can offer Claude to its own customers and let a customer keep Enterprise Frontier Safeguards (EFS) data in the customer's own Amazon S3 bucket. The customer applies the Terraform setup with an Anthropic organization ID that the company supplied.

| Moment | Customer | Company |
|---|---|---|
| Before the apply | Sends its AWS account ID, the bucket name and the AWS region | Holds the customer's user profile ID and registers the bucket |
| During the apply | Uses the bucket name it gave the company and passes `user_profile_id` | Answers in place of the Claude Console or Anthropic |
| After the apply | Reports that the apply is done | Presses "Test setup" |

If the company runs the file on a customer's behalf, it passes that customer's `user_profile_id` in the same way.

Agree on values that will validate before anything is registered. A bucket name has 3 to 63 lower-case letters, digits and hyphens. The organization ID has 1 to 128 lower-case letters, digits, `.`, `_` and `-`. Each begins and ends with a letter or digit. The profile ID is `uprof_` followed by 1 to 58 letters, digits and `_`, for example `uprof_011CZkZCu8hGbp5mYRQgUmz9`. The region is an AWS region name.

The region deserves extra attention because errors surface on both sides. The customer sees the apply stop when `AWS_REGION` or the AWS profile differs from the `region` variable, or when the region is outside the standard `aws` partition, such as GovCloud (US) or China. The company sees "Test setup" fail when the bucket sits in a region other than the one entered in the Console. Anthropic recommends us-east-1 when no Console command names a region.